Moderate Readiness is the middle band in the scoring guide that accompanies the readiness matrix in Anthropic's Enterprise AI Transformation Guide. It applies to an organization whose scores across the matrix's eight dimensions, each rated from 1 to 6, add up to 16-29 points. The guide advises such an organization to begin with 3-5 strategic pilots while it addresses its foundational gaps.